**Why a quiet key can be throttled by a busy one**

A key that sends ten Claude Compliance API requests in a minute can still be refused when other keys under the same parent organization have already used up that minute's 600. Counting is done per parent organization, neither per key nor per endpoint. Compliance Access Keys and linked organizations' Admin API keys all spend one allowance across `/v1/compliance/*`. This allowance is called the shared limit. Where a Claude Console organization stands alone with no parent, it holds the same 600 per minute itself, pooled over its Admin API keys.